**I need to archive a Claude Platform workspace so I can delete the user profile attached to it. Archiving clears out the files too, and I can unarchive if I forgot something, correct?**

Neither is correct. Archiving a workspace can't be undone, and it stops all requests through that workspace. It also doesn't delete the workspace's files or message batch results. They remain, but once the workspace is archived you can no longer download them or delete them.

All the cleanup therefore has to come first. Take out whatever you still need, delete anything you have to erase, and then archive the workspace through the Admin API or the Claude Console. After that, you can delete the user profile.